Priya keeps her company's infrastructure in Terraform. Before a planning meeting, she wants her configuration to show what caps Anthropic places on her organization's API traffic.

The Anthropic Terraform provider has a data source for this, `anthropic_rate_limits`. A data source reads existing information into a configuration. This one returns the organization's rate-limit entries in a read-only list called `items`. Its three arguments, `group_type`, `max_items` and `model`, are all optional, so an empty block is valid:

```hcl
data "anthropic_rate_limits" "all" {}

output "rate_limits" {
  value = data.anthropic_rate_limits.all.items
}
```

Her configuration must use `source = "anthropics/anthropic"`, the provider's only official address, and `terraform init` then installs it from the Terraform Registry. The provider is in public beta, so breaking changes may require her to update the configuration later.